**Q: We have both Claude Enterprise and Claude Platform, and I suspect a bunch of accounts haven't been touched in ages. Is there a tool that finds those and handles access reviews for both products?**

C1.ai handles both products. It integrates with the Claude Compliance API, the interface that exposes Claude activity to security and compliance platforms, and brings identity governance to Claude Enterprise and Claude Platform alike. You get dormant-account detection, access reviews informed by actual usage, and automated lifecycle workflows. This extends the same identity governance that C1.ai customers already run across the rest of their stack. Access differs by product: on Claude Enterprise only the Primary Owner can enable the Compliance API, while for Claude Platform you contact your Anthropic sales team. C1.ai provides a setup guide.